`low` and `medium` effort are the primary control for token cost and response time on Claude Opus 5, and they can be used liberally wherever your evals show that quality holds. The model supports all five effort levels and defaults to `high`. Above the default sit two more options: `xhigh` is for demanding coding and agentic work, and `max` is for a task that justifies unconstrained token spending. Each level is selected with `output_config.effort` in the Messages API.